A `404` from `GET /v1/organizations/connectors/{connector_id}/rbac_roles` does not always mean that the path is wrong. The List Connector RBAC Roles endpoint of the beta Claude Connectors API (Claude Enterprise organizations only) answers exactly as though it did not exist when a request leaves out its beta header. Each request must send `anthropic-beta: ce-connectors-2026-09-16`, so that header is worth checking when a call returns `404`.